The "Share" button to the right of a private Claude project's name adds members to that project on Team and Enterprise plans. In the window that opens, the user adds people from the organization by name or email address and selects a permission level, either "Can view" or "Can edit." Pasting a list of email addresses into the "Add people or groups" field adds several users at once. The new members receive the project and its knowledge base, while the sharer's chats stay private unless the sharer chooses to share them.